`type`, `bundle_target_id`, and `id` make up the response to a Bundle detach in the Claude Tag API (beta, Claude Enterprise organizations only). A Bundle is a named set of access for Claude, and a Bundle target is one attachment of it to a Slack channel or workspace.

```json
{
  "type": "bundle_target_deleted",
  "bundle_target_id": "btgt_011CZkZpBv9yQd6wKhAr8MnU1CZkZwPd5fSj8tMxUr3ZcH",
  "id": "btgt_011CZkZpBv9yQd6wKhAr8MnU1CZkZwPd5fSj8tMxUr3ZcH"
}
```

The `type` is `bundle_target_deleted`. The other two fields repeat one value, the `btgt_` ID of the deleted target.